**Token headers and `env` credentials in plugin MCP configuration**

Token-based authentication, as the plugin-dev plugin's mcp-integration skill describes it for Model Context Protocol (MCP) servers in Claude Code plugins, places a static or environment-variable token in the server's `headers`. The required environment variables should be documented in the README.

```json
{
  "type": "http",
  "url": "https://api.example.com",
  "headers": {
    "Authorization": "Bearer ${API_TOKEN}"
  }
}
```

A stdio server, which runs as a local process, receives its configuration and credentials through the `env` object, with entries such as `"DATABASE_URL": "${DB_URL}"` and `"API_KEY": "${API_KEY}"`.